The CONTRIBUTING.md file of the anthropics/anthropic-sdk-go repository closes with a licensing term for people who contribute to the Anthropic SDK for Go. It reads: "By contributing to this repository, you agree that your contributions are licensed under the Apache License, Version 2.0". The sentence refers readers to the repository's LICENSE file.